**Q: I come from web development and I'm new to MCP. Is there anything like HTTP's public versus private caching?**

There is. The Model Context Protocol proposal SEP-2549 (created 2026-04-09, status Final) defines a result field named `cacheScope` that controls who may cache a response:

```typescript
cacheScope: "public" | "private";
```

It mirrors HTTP `Cache-Control: public` versus `Cache-Control: private`, applying the same semantics at the MCP protocol level. With `"public"`, any client or shared intermediary such as a gateway or proxy MAY cache the response and serve it to any user. With `"private"`, only the requesting user's client MAY cache it, and shared caches MUST NOT hand it to a different user. Later protocol changes appear in the current MCP specification, not in SEP-2549.